**We run two copies of our listener against the same Zoom WebSocket subscription. I suspect the second one is kicking the first off. Is that plausible?**

Yes, that matches a known limit. Zoom WebSockets event subscriptions have a single-connection limit per subscription, and the WebSockets troubleshooting guide in the partner-built Zoom plugin for Claude warns that a new connection may close the previous one. If both of your listeners connect to one subscription, the second connection may be what closes the first.

The guide counts this limit among the common causes of disconnects and reconnect loops. Its advice is to ensure only one active connection per subscription, so in your setup only one copy of the listener should hold the connection at any time.